**Q: So once reg-gap-analysis finds a law's effective date, timing is settled? One date, everything kicks in?**

No, a single date often doesn't tell the whole story, according to the reg-gap-analysis skill in Anthropic's ai-governance-legal plugin (anthropics/claude-for-legal). The skill notes that many AI laws phase in obligations over 2-4 years. It also points out that a regulation's enforcement date is often different from its effective date, and that specific provisions can have their own phase-in periods. For that reason Claude is told to note which obligations are live and which are upcoming, and to verify that the information is current.